Editing Slack channels one by one in claude.ai is avoidable when Claude's model, instructions or on/off state must fit each team. A Claude Enterprise organization, the only kind that is eligible, can send those changes by API request. The samples run with an Enterprise Admin API key placed in `ANTHROPIC_API_KEY`. The interface is the Claude Tag API, a beta whose header is `experimental-claude-tag-2026-10-21`.